The Atlan plugin for Claude Code supports glossary management and data mesh operations in a user's Atlan data catalog. Glossary management covers three kinds of object: glossaries, terms and categories. Data mesh operations cover two: domains and data products. Both areas are among the plugin's core capabilities and are reached through natural language prompts, such as "List all data products in the Finance domain".